**Learn with Coursera: An Overview**

Learn with Coursera is a plugin listed in the Claude plugin marketplace on claude.com. Its job is to take a learning goal and turn it into a personalized Coursera experience, and its listing describes the role it plays as that of an AI learning advisor. The plugin has one stated prerequisite: the Coursera connector must be enabled, because catalog search and content delivery depend on it.

The work is organized into three steps that run in order. Diagnosis comes first, when the plugin asks questions to establish what the user needs. Search and delivery come second, when the plugin looks through Coursera's catalog and returns matching content in real time. The third step is called Path Finder, and it ends in a recommendation for what the user should do next.

What arrives in the second step is one of four kinds of resource. It may be a structured course, a hands-on project, a short video, or a live roleplay session.

Delivery of that resource is not the end of the interaction. Once the content has been provided, Learn with Coursera maps a personalized learning path forward, and it bases that path on the user's professional context and goals. A user therefore leaves with two things: a piece of Coursera content that matches the diagnosis and a direction for continued study.